**Troubleshooting: Claude Code is waiting for me and I get no alert**

Claude Code has two separate alert paths for a waiting permission prompt, one to the terminal and one to the phone. Check each on its own.

*Nothing happens in the terminal.* The string setting `preferredNotifChannel`, listed in `/config` as **Local notifications**, decides how Claude Code signals a finished task or a pending permission prompt. Its default, `"auto"`, sends a desktop notification only when Claude Code detects iTerm2, Ghostty, or Kitty. In Terminal.app, `"auto"` rings the bell only if Terminal's audible bell is turned off, and in every other terminal it does nothing. For a signal that works in any terminal, put this in any settings file:

```json
{
  "preferredNotifChannel": "terminal_bell"
}
```

A mod's notifications use this same setting.

*Nothing arrives on the phone.* The Boolean `inputNeededNotifEnabled`, unset by default, requests a push notification when a permission prompt or question needs your input. In a local session, Claude Code sends these pushes only while Remote Control is connected, so confirm that connection first.

*The row is on, yet no push arrives.* The **Push when actions required** row in `/config` displays a value set in `~/.claude/settings.json`, but notifications follow the value saved to your account. Changing the row is what saves it there. When the row already shows what you want, change it and then change it back.

*The row is missing.* **Push when actions required** appears only with feature-flag fetching on.

*The behavior does not match any settings file.* For both keys, Claude Code also reads a value that an older version left in `~/.claude.json`, so look there too.